**Reusing a refusal handler for batch output**

Logic written to inspect refusals on ordinary Claude API calls can read batch refusals too, because a refused batch request's message carries the same `stop_details` object and a `stop_reason` of `"refusal"`. The trap is in where the logic gets attached. Hooking it to the errored results misses every refusal, since a refused request isn't reported as an error. It belongs on the results marked `result.type: "succeeded"`.